**Q: New to Claude here. I'd like it to always check with me before diving in and to keep its explanations short, no matter what I ask. Where does that kind of thing go?**

Put it in custom instructions. These are general preferences about how Claude works with you, and they apply universally to everything Claude does for you. Two typical ones match your request closely:

- "ask clarifying questions before starting"
- "keep explanations concise"

Because custom instructions affect every task, they fit preferences you want in place all the time. Guidance that matters for only one type of work fits better in a skill, which is a packaged approach that Claude activates only when it's relevant.